**Intended users of the Owkin integration**

The Owkin integration with Claude is meant for pharma researchers and healthcare providers, and it is for Research Use Only. It connects Claude to Pathology Explorer, Owkin's AI agent for H&E pathology slides. Example users include translational and immuno-oncology researchers, novel drug discovery teams, drug development and biomarker discovery teams, digital pathology research groups, and companion diagnostic development groups.